**Capacity planning question: which rate limit do the agents in a Managed Agents workflow run draw from?**

They draw from your organization's existing Messages API rate limits. In Claude Managed Agents (dynamic workflows, beta), a workflow run's agents work in session threads, and every model request from a thread counts toward the limits for the model that thread uses, together with your other traffic on that model.

Suppose a run's threads use `claude-sonnet-5` and your customer-facing app calls `claude-sonnet-5` as well. Both count toward the same limits, and a run can have up to 64 threads working at once (a number the API doesn't guarantee). Leave room for a run within those limits, or request higher limits.